A contractor has built a chat message with yes and no buttons for expense claims. When a manager clicks one, nothing happens yet, and he needs the server to learn the choice, record it, and tell the manager.

In Zoom's `zoom-erp-chatbot-sample` for Zoom Team Chat, a button click arrives as the `interactive_message_actions` event. The Zoom plugin's Team Chat samples reference shows the handler:

```javascript
case 'interactive_message_actions': {
  const action = payload.actionItem.value;
  const [decision, expenseId] = action.split('_');
  
  await updateERPStatus(expenseId, decision);
  await sendConfirmation(payload.toJid, decision);
}
```

The clicked button's value is in `payload.actionItem.value`. Because the sample's buttons carry values shaped as `approve_${expenseId}` and `reject_${expenseId}`, splitting on the underscore gives the decision first and the expense ID second. The handler then calls `updateERPStatus(expenseId, decision)` to update the Enterprise Resource Planning status and `sendConfirmation(payload.toJid, decision)` to reply.